**Claude Enterprise plans: minimum seat count**

Claude Enterprise plans require a minimum of 20 seats. A seat is assigned to one named individual, and on usage-based Enterprise plans it is the Enterprise seat, priced per user per month and billed annually. An organization on an Enterprise plan can have more than 20 seats, but it cannot have fewer.